**A control comes back `failed` with `current_value` set to `null` from the Compliance API's Security posture endpoint. What date does the 15-day wait run from?**

It runs from the first run of your daily check that shows that `status`. If your store has no activity for the control, or the newest one's value isn't `control_failed`, this is decision-table row 11: you lack an attestation as Failed. Read the Activity Feed again, and store and flag a placeholder (a stand-in record) only if nothing arrives within those 15 days. Row 10, where the response shows an unmatched attestation, counts from `attested_at` instead. On your first run for the organization, store the placeholder at once, with no review.